Checking a payload and changing a payload are two different jobs, and the Model Context Protocol (MCP) Interceptors Working Group plans a separate type for each. A component that inspects and answers pass or fail is called a validator. A component that transforms the context payload is called a mutator. Together they make up the interceptor, which the group's initial charter (2026-04-21) proposed as a new MCP primitive still to be specified.